Workspace geo is the Claude Platform data residency setting that controls where data is stored at rest and where endpoint processing, such as image transcoding and code execution, takes place. Its value is fixed at the moment a workspace is created, and it can't be edited later. At present the only workspace geo on offer is `"us"`. The setting is independent of inference geo, which governs where model inference runs for each request.